**Java SDK and a gateway that needs `X-Api-Key`**

*I figured calling `apiKey` on the Java builder always produces `X-Api-Key`. After upgrading, our gateway says otherwise. How do I restore the header?*

In the Anthropic Java SDK for Claude API version `2026-10-21`, `apiKey` on the `AnthropicOkHttpClient` builder results in `Authorization: Bearer <key>`. If the gateway has to keep reading `X-Api-Key`, drop the `apiKey` call and add the header with `putHeader`:

```java
AnthropicClient client = AnthropicOkHttpClient.builder()
    .putHeader("X-Api-Key", apiKey)
    .build();
```

Here `putHeader` takes the place of `apiKey`. The Claude API accepts a key in either header, so `X-Api-Key` remains valid.